**Delegating the back-and-forth before a merge**

Between opening a pull request and merging it, checks fail, reviewers leave comments, and changes get requested. You can hand that cycle to Claude from Slack: it deals with each failure, comment, and change request on arrival until the pull request reaches a mergeable state, while you keep the approval and the merge. Claude Tag offers this for GitHub repositories an admin granted to your channel. One safeguard is needed to stop Claude from doing the merge itself: GitHub branch protection rules limiting who may merge have to be enabled.